**Reading the input token rate limit chart**

*On the Claude Console Usage page, I've been reading "Rate Limit Use + Caching - Input Tokens" as my average input tokens, cached ones included. Is that right?*

No, on both counts. That chart displays the hourly maximum, not an average, and what it measures is uncached input tokens per minute (ITPM). Caching appears as its own figure: the cache rate, which is the percentage of input tokens read from the cache. The chart also shows your current ITPM rate limit, so you can compare each hour's peak of uncached input with the limit. You'll find it in the per-model rate limit use section at platform.claude.com/usage.